`events/list` returns the event types an MCP server offers under the Events extension (SEP-3415, created 2026-10-05, Model Context Protocol revision `2026-07-28` and later). Its optional `cursor` param handles pagination. Each entry in `events` has `name`, `description`, `delivery`, `inputSchema`, `payloadSchema` and optional `_meta`; `payloadSchema` is the JSON Schema for `data` in delivered events.

```jsonc
{
  "resultType": "complete",
  "events": [
    {
      "name": "incident.created",
      "description": "Fires when a new PagerDuty incident is created",
      "delivery": ["webhook", "push", "poll"],
      "inputSchema": { "...": "..." },
      "payloadSchema": { "...": "..." },
    },
  ],
  "nextCursor": "...",
}
```

`nextCursor` appears when more pages exist, as in `tools/list`.